Some Claude plugins can alter Claude Code itself, changing its behavior and what it displays. The component that does this is called a mod: code that ships in the plugin and runs inside Claude Code. Along with agents, hooks and local connectors, it belongs to the group of plugin parts that execute code, so check whether a plugin includes one when judging whether to install it.